**Cutting an agent off from a protected MCP server**

To end an agent's use of an MCP server in self-hosted Claude Managed Agents, begin by stripping that server's entries and toolsets from the agent. Do the same for every subagent listed by any version of the agent. Next, ask the authorization server to refuse all of them and revoke their tokens, then restart your servers. Finally, if other vault credentials exist for the same MCP server, revoke each at its issuer. This sequence stops access granted through workload authorization grants, a beta feature.